**Do I need to route `generated_files` IDs by prefix?**

*Question:* Some IDs in a chat message's `generated_files` array start with `claude_file_` and others with `claude_gen_file_`. Should my Compliance API client branch on the prefix when fetching them?

*Answer:* No branch is needed for content or metadata. The Claude Compliance API's generated-file endpoints, `/v1/compliance/apps/chats/generated-files/*`, accept every ID in `generated_files`, whichever of the two forms it has, so send all of them there.

An ID in a form these endpoints don't accept returns a 400 `invalid_request_error`. Passing a chat ID by mistake, for example, gives:

```text
Invalid claude_gen_file_id format: 'claude_chat_01H5CWunD7RpVJ5bHa8RCkja'
```

The plain file endpoints (`/v1/compliance/apps/chats/files/*`) are the wrong default for this array, since they reject `claude_gen_file_...` IDs.